Picture an organization where no admin or owner can get onto a listed network and the checkbox for opening the settings from any IP address was left clear. Nobody can reach the page to edit the IP allowlist (beta), whether in the Claude Console for Claude Platform or in claude.ai for Claude Enterprise. The remaining fix is to have the allowlist turned off by asking Anthropic support at support.claude.com.